Staging and production behave differently at a drone-survey firm. The staging model proxy accepts a signed statement straight from the firm's signing service, while the production proxy wants an OAuth token. One mechanism in self-hosted Claude Managed Agents handles both cases.

With `inference.provider: gateway` and `inference.credentials.supplier: oauth_exchange`, the server gets short-lived gateway tokens in up to two steps. It first calls an HTTP callback, at the required `inference.credentials.assertion.url`, which returns a signed assertion. It can then trade that assertion at an OAuth token endpoint. The `exchange` settings are optional as a group, and without them the gateway is sent what the callback returned.

```yaml
inference:
  credentials:
    supplier: oauth_exchange
    assertion:
      url: "https://signer.example.com/assert"
      auth:
        type: bearer_file
        token_file: /run/secrets/signer-token
    exchange:   # production only
      token_url: "https://idp.example.com/token"
      grant_type: "urn:ietf:params:oauth:grant-type:jwt-bearer"
```

Staging drops the whole `exchange` block, and production keeps it.